**Which cookies on Anthropic's websites fall under analytics? Names and lifespans, please.**

Anthropic's own first-party analytics cookies are `ajs_anonymous_id` and `ajs_user_id`, used for performance and analytics, with a 1-year lifespan. Google contributes various Google Analytics cookies whose domains and lifespans vary. LinkedIn has four. `li_giant` (7 days) and `oribi_cookie_test` (session) handle conversion tracking analytics, while `oribili_user_guid` (1 year) and `ln_or` (1 day) are for analytics. The first-party and LinkedIn cookies are used on .anthropic.com and claude.ai. Analytics cookies are not necessary to deliver Anthropic's Services; they enhance the Services' performance.